The team behind a hotel concierge chatbot on Claude Sonnet 5.5 has captured a long guest conversation as raw API requests. They want a yes or no for every step: did the app alter what it had already sent, and what sort of alteration was it?

This matters because Sonnet 5.5 has preserved thinking, which ties each `thinking` block to the system prompt, tools and messages before it. The migration script `prefix_diff.py` gives that answer. For every two consecutive requests it prints `MATCH` or `MISMATCH`. A mismatch carries a verdict written in the Claude API's own vocabulary:

```text
kind=system_changed; pattern=system_rerendered; sections=system; changed_validated=system.0
```

Here the changed section is `system`, and the script guesses that the prompt was re-rendered. The team now knows to inspect their prompt assembly first.